# Troubleshooting: rejected requests and missing telemetry on a Claude apps gateway

Each entry starts from a symptom and names the relevant behavior or `gateway.yaml` key.

**Requests with large files or images return `413`.** The body exceeds `limits.max_request_bytes`, which is 32 MiB unless you changed it. The gateway refuses such requests before it buffers the body. Increase the value.

**A request returns `414`.** Someone has set `limits.max_url_length`, a key that has no value by default, and the URL is longer than it permits.

**A request returns `431`.** The headers in total are over the limit. That limit is 256 KiB, or a smaller figure if `limits.max_request_header_bytes` is set. Check whether the key is lowering it. Raising the key past 256 KiB is no fix, since larger values have no effect.

**A request returns `403` with audit reason `xff_unparseable`.** A trusted proxy, meaning one listed in `listen.trusted_proxies`, sent an `X-Forwarded-For` entry that isn't an IP address, so the gateway can't tell who the client is. It refuses the request when either `access_control` list (`allow_cidrs` or `deny_cidrs`) applies to it. When neither applies, there is no `403`: the request is served, and the proxy's own address stands in as the client IP for per-IP rate limits and audit. Search the gateway log for the warning that names what to check, which is written only once.

**Telemetry is missing, yet clients report no errors.** The gateway answers an exporting client with success whether or not the telemetry destination accepted the data. It has no buffer, retry, or storage for telemetry, so an export that fails to arrive is dropped. The evidence is a warning in the gateway's log for the failing destination.